Amazon Bedrock is the single exception to one of Claude Fable 5.2's breaking changes. Claude Fable 5.2 runs there on the `bedrock-runtime` endpoint only, through an inference profile ID such as `global.anthropic.claude-fable-5-2`, and it doesn't reject the earlier computer use tool, `computer_20251124`. Everywhere else, declaring that tool in a Claude Fable 5.2 request fails with a 400 error. Claude Platform on AWS is a separate platform from Amazon Bedrock, so the exception doesn't extend to it; code there declares `computer_toolset_20260801` instead.